Enabling API tracing, Claude's OpenTelemetry tracing on the API side, comes down to adding a destination. There are two places to add it: the Claude Console and the Admin API. Whichever route is chosen, the Admin permission is required. API tracing is supported on three platforms, namely the Claude API, Claude Platform on AWS, and Claude Models on Google Cloud (Anthropic managed).